Eligible Claude Enterprise organizations gained a beta feature for asking Claude about their own usage of it, according to a Claude changelog entry from Anthropic dated Dec 17, 2026. Availability at that date was limited in two ways: the release was a beta, and it covered only Enterprise organizations that are eligible. The feature announced that day is called Smart Reports MCP.